Contentsquare's Claude plugin includes three search tools, searchMappings, searchGoals and searchSegments. Alongside them it lists getPageGroupsForMapping and list-projects. These five names appear among the 21 tools on the plugin's page in the Claude marketplace, where Contentsquare is presented as an experience analytics platform for digital businesses that can be added to Claude.